**Worktrees left behind by deleted Code tab sessions**

Worktrees belonging to Code tab sessions in Claude Desktop can outlast the sessions themselves. Claude Desktop may leave one in place after deleting its session, for example if the worktree contains uncommitted changes, is locked, or can't be removed. Administrators clearing Claude Code data from a computer should therefore check the worktree folders, usually `<project-root>/.claude/worktrees/` or the folder in the **Worktree location** setting.